**What controls the tax on a Claude purchase**

When Anthropic works out the tax on a Claude subscription or on Claude API usage, the calculation is driven by one piece of account information: the billing address. A customer who wants to understand why taxes on their Claude purchases were calculated a certain way should look at the billing address first, and should confirm that it reflects the primary place of business receiving the product.